Inside the example pod for Claude Code's self-hosted Agent Proxy on Kubernetes, the folder `/etc/agent-proxy-tls` shows the interception certificate authority and the TLS files side by side, although they are stored in separate Secrets. A projected volume makes that possible by combining `agent-proxy-ca` and `agent-proxy-tls`. The Agent Proxy key appears in another folder, `/etc/agent-proxy-key`, from the Secret `agent-proxy-key`. Each mount is read-only, and each volume sets `defaultMode: 0440`. The key's Secret must not be mounted at `/etc/agent-proxy/agent-proxy-key`, because the proxy's `doctor` check refuses a Secret volume's linked files at that path.